**Migrating attachments to a new bucket and shrinking the images on the way. Safe for chats with thinking blocks?**

The move is safe, but the shrinking falls outside the allowance. With preserved thinking, the Claude API checks that the conversation before a replayed `thinking` block is unchanged. A rotated or re-signed URL for an image or document passes that prefix check when it serves the same bytes as the URL it replaces.

A resized or recompressed image has different bytes, so the condition no longer holds. Copy files that existing conversations reference without modifying them, compare checksums before and after, and then swap in the new links. Apply the smaller versions to new uploads only.